**Adapting an existing stream loop for SDK-executed tools**

A Python event loop for Claude Managed Agents that already approves or denies built-in and MCP tool calls needs one addition and one restraint before it is paired with the session tool runner, the SDK helper `client.beta.sessions.events.tool_runner`. The addition: paused custom tool calls also need the loop's confirmation, because the runner never supplies one. The restraint: the loop must not call the custom tool's function, as execution is the runner's job. In code, the condition widens to include `agent.custom_tool_use`:

```python
paused = (
    event.type == "agent.tool_use"
    or event.type == "agent.mcp_tool_use"
    or event.type == "agent.custom_tool_use"
) and event.evaluated_permission == "ask"
```